**My Claude Code guard hook is a single `guard.exe`. Windows, no Git Bash. How should I configure it?**

Use exec form: the program goes in `command` and its arguments go in `args`. Claude Code then launches the program directly, with no shell. Add `"onFailure": "block"` too (v2.1.295 or later):

```json
{
  "type": "command",
  "command": "C:\\Tools\\guard.exe",
  "args": [],
  "onFailure": "block"
}
```

The empty `args` array is for a program that takes no arguments. Don't drop the `onFailure` line, because without it the call can go ahead when the program fails, is missing, or times out. This approach is for one `.exe` and doesn't cover `.cmd` or `.bat` files.